Does streaming a tool's input unbuffered, by setting `eager_input_streaming` on a user-defined tool, rule a Claude API request out of zero data retention (ZDR)? It does not, as such requests are ZDR eligible. The answer has a qualification, because Covered Models are subject to restrictions. The feature to which this eligibility and its caveat belong is fine-grained tool streaming.